**How to link Claude Security document events to version history**

This procedure uses the Claude Compliance API to connect activity records with the versions of a knowledge document, such as a threat model, in a Claude Security scan project. Version identifiers look like "memver_...".

1. Query the feed with the `activity_types[]` filter, which cannot be combined with `exclude_activity_types[]`. A request for restores looks like this:

```
GET /v1/compliance/activities?activity_types[]=claude_security_knowledge_document_version_restored
```

The other three document types are `claude_security_knowledge_document_created`, `claude_security_knowledge_document_updated` and `claude_security_knowledge_document_deleted`. Keep paging until `has_more` is `false`, since a page can be shorter than `limit` while more results remain.

2. On a creation event, read `memory_version_id`. It identifies the version that the creation produced and ties the event to the document's history. The field is optional, and it is missing in the rare case that no version identifier is available.

3. On a restore event, read two fields and keep them apart. `restored_from_memory_version_id` points to the older version whose text was written back. The optional `memory_version_id` points to the new version that the restore produced, and it is likewise missing in the rare case that no identifier is available.

4. On a deletion event, look for a differently named field, `previous_memory_version_id`. It gives the version that was current at the moment of deletion. Expect it to be absent when it could not be confirmed which version was deleted.

5. Record a missing version as unknown, and keep the event in the timeline.